Before his team installs anything new, Marcus, an engineering manager at a food delivery startup, likes to know exactly what it brings along. He is looking at the Kobiton Testing plugin in the Claude marketplace and wants an inventory. The plugin includes five skills: create-test-run, drive-automation-session, monitor-test-run, run-automation-suite and run-interactive-session. It also adds two commands that a user types: `/doctor`, for read-only health checks, and `/setup`, for fetching Kobiton credentials. Finally, it has one hook, SessionStart, which runs when a session starts. Alongside these, the plugin carries a Kobiton connection to api.kobiton.com. That is the complete list Marcus can put in his notes: one connection, five skills, two commands and one hook.